While building a price-monitoring agent for a furniture retailer, a developer wrote her own glue code. It reads each action Claude requests, decides whether to allow it, forwards it to a browser, and packages the outcome as a reply to Claude.

The browser and computer toolsets in the Anthropic Python and TypeScript SDKs (beta) take over that middle layer. The SDK connects Claude to her browser or desktop in three steps. First it runs whatever checks she has configured. Next it hands every call that passes to her driver, the component that operates the browser or desktop. Finally it constructs the `tool_result`, the reply to Claude's tool call, out of what the driver returned.

She still supplies the driver, ideally one from a provider, and chooses the checks, such as a URL policy for `navigate`.